The Eulerian Marketing Platform MCP, which connects Claude to a Eulerian Technologies account, has an Analytics & Reporting area. According to its Claude marketplace listing, Claude can use it to query both real-time and batch analytics data across any dimension or metric. The same area covers running flat aggregate reports, scheduling automated reports, and generating AI-powered insights from the account's traffic and conversion data.